**Copying a role or deleting its privileges in Zoom Contact Center**

To make a duplicate of a Zoom Contact Center role, an integration calls `POST /contact_center/roles/duplicate`, which carries the operation ID `Duplicatearole`. Deleting privileges from a role is a separate request from deleting the role itself: it goes to `DELETE /contact_center/roles/{roleId}/privileges`. The endpoint inventory of the partner-built Zoom plugin (anthropics/knowledge-work-plugins) summarizes that second call as "Delete role privileges" and names it `Deleteroleprivileges`.